Anthropic can change the wording of a control's current value, the text that the Compliance API's Security posture endpoint (`GET /v1/compliance/organizations/{organization_id}/security_posture`) returns in `current_value`. That rewording has a consequence for attestations. When the organization had accepted a risk on the value, the acceptance is not in effect after the wording changes. A reviewer who finds that a control no longer shows an accepted risk as in effect can consider a reworded current value as one possible cause.